Applicants to a coworking space complain that the booking assistant often gives up halfway. The developer has wrapped some tools in counters to tally errors, but the numbers are incomplete, and nothing shows which of the cooperating agents is the expensive one.

Two tabs in the Inspector panel of the Claude Console's session viewer answer this for Claude Managed Agents, which is in beta on the Claude API and Claude Platform on AWS. The Tools tab shows the tools the session's agents are configured with, plus call counts, failures, and median duration. Select a tool to see its calls and jump to one in the transcript. The Threads tab lists each thread's status, context size, and cost, and selecting a thread brings up details such as agent, model, context usage, and cost. Access is limited to Developers and Admins.